**Q: I'm partway through the openshell-policy demo and a bit lost on where the agents come from and where the environment key goes. Can you walk me through it?**

In the `openshell-policy` demo from anthropics/claude-quickstarts, `make apply` runs `ant apply` on `agents/` and `environments/`, creating the demo agent, the reviewer and an environment for each. It then maps the worker environment to the `hello` profile. Afterwards, mint a key for that environment in the Console (Environments, the environment `ant apply` just created, Keys) and put it in `.env`:

```sh
make apply
cp .env.example .env    # uncomment ANTHROPIC_ENVIRONMENT_KEY= and set it
```

Storing the key in a file is fine for the demo. In production, keep it in a secrets manager.